Imagine that Claude calls a `send_email` tool defined by your application and the send fails because the address is malformed. You still owe the Claude API a tool result, and that result should explain the problem in an informative message, such as one saying that the recipient address is not valid. Claude's typical response is to acknowledge the error and either ask for clarification or try another approach. The setting that identifies the result as a failure is this one:

```json
"is_error": true
```